**Decision guide: does this issue belong to the MCP Apps Working Group?**

MCP Apps is the official extension for interactive user interfaces over the Model Context Protocol (MCP). Its Working Group (WG) covers the interactive UI surface and its integration points, and several neighboring topics have other owners.

**A change to base MCP semantics, transports, or lifecycle.** The MCP Apps WG does not own the core protocol. Propose the change through the SEP process, MCP's route for proposals. The relevant group or the Core Maintainers own it.

**How a host looks or feels.** Each host decides its own user experience and visual design. The WG standardizes the interoperability and security contract.

**A problem in one particular app.** An app built on the extension remains its author's responsibility.

**Agent loops or sub-agent coordination.** These belong to the Agents IG. Interactive UI inside agentic flows and task lifecycles is the part on which the MCP Apps WG coordinates with that group.

**Task management.** The Tasks and Events WG owns it.

**Sandboxing, permissions, or auditing what a UI triggers.** This is in scope. The MCP Apps WG is responsible for the security model, which consists of the threat model, sandboxing, security policy, permissions, and auditability of UI-initiated actions. The Security IG is a related group for sandboxing, permissions, and review of UI-initiated actions.

**App discovery, distribution, or metadata.** The MCP Apps WG coordinates on these with the Registry WG.

**SDK support in a language other than TypeScript.** The reference implementation is TypeScript. Support beyond it, along with SDK consistency, is coordinated with the SDK WG.